Key scoping matters for an `environment_variable` vault credential in Claude Managed Agents (beta) even though the agent never sees the secret's value. The key is substituted into the agent's outbound requests, so every action the key permits is an action the agent can take. Extra permissions raise the potential damage should the agent behave unexpectedly. Issue the API key with just the permissions that the agent's task calls for, then store that key in the vault.